Ines wrote her own Model Context Protocol (MCP) client from scratch for an embedded device, using no official library. She asks a friend whether she will be told when something her client depends on is about to disappear from the protocol.

Under SEP-2596, the feature lifecycle and deprecation policy created 2026-04-17, the warning reaches developers through official SDKs, because the Tier 1 SDK obligations place it there. An implementer who neither uses an official SDK nor reads the specification changelog receives no warning before a feature is removed. SEP-2596 names this gap among its open questions. Ines has two ways to stay informed under that policy: adopt an official SDK that surfaces deprecation warnings, or read the changelog for each new specification revision.